To store a PDF in the Claude Files API for one day and then read back its ID and expiry time, a Go program makes a single upload call and prints the `ID` and `ExpiresAt` fields of the result. With the Anthropic Go SDK at 1.65.0 or above and no beta header, the day is written as 86400 seconds, wrapped in `anthropic.Int` and assigned to `ExpiresInSeconds`.

```go
// report is an open PDF file
temporary, err := client.Files.Upload(ctx, anthropic.FileUploadParams{
    File:             anthropic.File(report, "report.pdf", "application/pdf"),
    ExpiresInSeconds: anthropic.Int(86400),
})
if err != nil {
    log.Fatal(err)
}
fmt.Println(temporary.ID, temporary.ExpiresAt)
```